In the workbook exported by tres-export-3rd-party-contacts, a skill of the TRES Finance plugin for Claude Code, the "Contacts" tab arrives with only one column filled. Contact Address holds each address identifier in its original casing. Contact Name and Contact Tag stay blank so that the user can complete them. Rows are sorted by total fiat volume, meaning inflow plus outflow value, in descending order, which is also the order of the companion "Address details" tab.